**Handing off a side task with the full conversation in Claude Code**

Sometimes a side task needs everything discussed so far, and you want its result delivered back to the conversation you're in while you carry on. Claude Code handles this with a forked subagent, a background subagent that inherits the whole conversation, started by `/subtask <task>`. A different need, a copy of the conversation running as its own background session, is served by `/fork`. With agent view turned off, the arrangement changes: `/subtask` is unavailable and `/fork` is what creates the forked subagent.